**Off the office network, my local Code sessions in Claude Desktop on 3P drop the old proxy by themselves. A colleague whose sessions start through a corporate launcher stays stuck on it. Why the difference?**

Claude Desktop on 3P normally keeps handing new sessions the last proxy it was given for the inference endpoint. Local Code sessions get an extra check first. If the OS or PAC (proxy auto-configuration) answer is currently a direct connection, the inference endpoint accepts a connection, and the remembered proxy doesn't, the app skips that proxy. Sessions started by a corporate launcher are left out of the check, which explains what your colleague sees. They can clear the proxy by quitting and reopening Claude Desktop.